**Surely blanking out a setting isn't "storing anything new"? I'd expect a restricted compliance configuration to allow a Claude Tag API POST that just unsets a value.**

It doesn't. For an organization under a restricted compliance configuration, such as zero data retention, the Claude Tag API (beta, Claude Enterprise only) refuses every `POST` request, even one that only clears a value. The response is `403` with `compliance_configuration_restricted`:

```text
this organization's compliance configuration does not let Claude Tag store anything new
```

`DELETE` requests are still accepted. Such an organization can also remove a channel while Claude is on in it, which other organizations can't do until they turn Claude off there. To learn what your organization can change, ask your Anthropic account team.